**Q: Matter workspaces on. Where does the employment-legal investigation skill save outputs, and can it read my other matters?**

With matter workspaces enabled, the internal-investigation skill of the employment-legal plugin (in Anthropic's claude-for-legal repository) has Claude write outputs to the active matter's folder:

```
~/.claude/plugins/config/claude-for-legal/employment-legal/matters/<matter-slug>/
```

It also has Claude load that matter's `matter.md` file, which holds matter-specific context and overrides. Other matters are off limits unless you change a setting: the skill tells Claude never to read another matter's files unless `Cross-matter context` is `on`. All of this applies only when `Enabled` under `## Matter workspaces` in the practice-level CLAUDE.md is not `✗`, the default for in-house users.